**Setting tool permissions for a plugin's MCP server in Claude Desktop**

Tool permissions for an MCP (Model Context Protocol) server supplied by an installed plugin can be managed without Claude Desktop connecting to or launching anything. Since v2.110.0 (2026-09-15), a `managedMcpServers` entry can carry the server's `name` and a `toolPolicy` that overrides `orgPluginSettings` for that server across Chat, Cowork and Code. Older versions discard the entry, flag it under Configuration parse errors in the diagnostic report and use `orgPluginSettings`, so mirror the permissions there while they remain. A list containing nothing else is unreadable to them and should wait for a fully updated fleet. The entry is marked by setting `transport` to `policy-only`.